An account manager facing a customer deadline wants a price out today, but nobody has yet confirmed that the plant should pursue the work. She asks what happens if pricing goes ahead.

The intake form contract of the claude-for-manufacturing plugin covers this. A `bid_decision_state` of `draft` means Gate 2, the estimator confirming bid or no-bid at step 5 of the RFQ-to-quote chain, has not been passed. The `quote-build` skill then quotes only if the estimator says to in the run, and it records on the quote that it proceeded on an unconfirmed recommendation.

An earlier yes can also lapse, for example when later answers change the recommendation. If `bid_decision_reset` is set, the earlier confirmation no longer holds, so `quote-build` treats the form as `draft` and names what changed.